**Q: Does the Claude Messages API look at each `user` entry in my array separately? I append one entry per event, so a turn can have two in a row.**

It doesn't. The Messages API merges consecutive `user` messages, and this matters once you use async tools. An async call is first answered with a running result (`status: "running"`), and the results you send for it afterward are late results. When the API checks that a late `tool_result` comes ahead of other content, two back-to-back `user` entries count as a single message. If your event log appends a text note and then a late result, the note is ahead of the result, and the request returns the 400 error `` `tool_result` blocks must come before other content ``.